Whether a company even needs product review, or can accept it working differently, is the kind of question that leaders outside engineering must face to unlock the speed AI offers, in one DoorDash founder's view. DoorDash had to build alignment with its cross-functional leaders on changing how they work, on the grounds that AI velocity is a problem for the whole company and not engineering alone. That argument came from Andy Fang, in conversation with Claude Code creator Boris Cherny on Office Hours.